# Worked example: the Task Board in the email agent demo's UI design

The Task Board is one of the example use cases in the UI State and Components Specification, the TypeScript design spec for the email agent demo in `anthropics/claude-agent-sdk-demos`. It describes intended behavior rather than shipped code. Like every example there, it has four parts: one `.ts` UI state template, several `.tsx` components that show the state in different ways, `.ts` actions that change or export it, and `.ts` listeners that update it automatically from email.

**The state.** `task-board.ts` declares the ID `task_board` and this starting value:

```typescript
initialState: {
  tasks: [],
  columns: { todo: [], in_progress: [], done: [] }
}
```

**Filling it.** An email arrives with action items, and `task-extractor-listener.ts` extracts tasks from it.

**Showing it.** Three components can present the same tasks: `task-kanban.tsx` is a drag-and-drop Kanban board, `task-priority-matrix.tsx` is an Eisenhower matrix, and `task-timeline.tsx` is a Gantt-style timeline. Once a component instance is registered, the server tells the client over WebSocket to render it in the chat:

```typescript
{ type: 'component_instance', instance: ComponentInstance, sessionId: string }
```

**Changing it.** Four actions are available. `create-task.ts` adds a task, `update-task-status.ts` moves one between columns, `set-task-priority.ts` changes its priority, and `complete-task.ts` marks it done. When a component triggers one of these, the client sends the server a message that identifies the component instance, the action, its parameters and the session:

```typescript
{
  type: 'component_action',
  instanceId: string,
  actionId: string,
  params: Record<string, unknown>,
  sessionId: string
}
```